**Respond to Review Case (beta Compliance API)**

Respond to Review Case is a POST endpoint in the Claude platform's beta Compliance API. It sends the caller's conclusion on a review case, which is a case that Anthropic sent about flagged messages. The call is final in its effect: a response closes the case, and a closed case can't be reopened.

```
POST /v1/compliance/review/cases/{case_id}/respond
```